A security lead named Fatima has one week of reviewer time and dozens of risky code paths in a mobile messaging client. She needs to know where to start.

The early reachability audit of the attack-surface-analysis skill, in the Claude Security plugin for Claude Code, ranks its inventory on three keys in order:

1. **Exposure**: items early against more boundaries (authentication, victim interaction, protocol state transition) rank higher, with pre-authentication 0-click paths at the top.
2. **Sensitivity**: within a tier, the count of sensitivity properties, such as parsing attacker-controlled input or handling credentials.
3. **Complexity**: measures such as reachable lines of code and cyclomatic complexity.

Exposure leads because a bug's consequence is set less by the bug than by where it sits. A 0-click path runs on receipt with no victim action, so Fatima's reviewers would begin with unauthenticated paths of that kind.